**Q: Hi all, I'm running the email agent demo from anthropics/claude-agent-sdk-demos. My custom component displays, but it never changes live when an action updates the state. What should I verify?**

Live changes in the demo's UI State and Components System travel over WebSocket, as `ui_state_update` messages from the server to the client. When those updates don't arrive, there are three things to check.

First, make sure that the WebSocket connection is active. Second, open the browser console and look for WebSocket errors. Third, on the backend, verify that `UIStateManager` is initialized in `server.ts`. `UIStateManager` is the backend piece responsible for template discovery, hot reload and database operations for UI state.